**Q: What's the exact sentence Claude tacks onto household questions for CAISey, and is it repeated on follow-ups?**

A: The `ask-caisey.md` rules in Anthropic's Claude for Financial Advisors plugin call it the identity request. An opening question to CAISey, CAIS's assistant, about a household ends with it word for word:

> Please name the household you are answering about, and if more than one household matches, list them instead of answering.

A follow-up ends with a shorter form only:

> Please name the household you are answering about.

The full request applies when the opening question's subject is a household; an account as subject gets different wording.